An Anthropic commercial customer with zero data retention (ZDR) enabled will find that one group of models is unavailable, because those models need data to be retained for 30 days. An organization that has ZDR for Claude Code meets the same block inside Claude Code. In either case, the exception is express authorization from Anthropic for that specific organization. Anthropic calls the models that carry this 30-day retention requirement Covered Models.